Pulling an activity recorded months before September 24, 2026 will not reveal what a file was called. As of that date, Claude Compliance API activities concerning a file, project document or artifact leave out its name or title, whether they are old or new. The two affected fields, `filename` and `title`, come back omitted, set to an empty string, or set to `null`.